A product designer followed a colleague's setup notes, restarted Claude Desktop on her Mac, and sees none of the tools for talking to the team's agents.

She is setting up the TypeScript MCP server for Claude Managed Agents from anthropics/claude-quickstarts (`managed-agents/mcp-server-typescript`), which Desktop launches with the Bun runtime. When Desktop shows no `managed-agents` tools, the quickstart names two causes: the config path is wrong, or `bun` is not on PATH for the Desktop process. On macOS the config file is `~/Library/Application Support/Claude/claude_desktop_config.json`. The advice is to use an absolute path to `bun` and to check Desktop's MCP logs. The relevant lines of the server entry look like this:

```json
"command": "/absolute/path/to/bun",
"args": ["run", "/absolute/path/to/managed-agents/mcp-server-typescript/src/server.ts"]
```